# Worked Example: Token Costs in an Agent with 20 Agent Skills

Consider an AI agent that supports Agent Skills and has 20 skills installed, one of them named `pdf-processing`. Like every skills-compatible agent, it uses progressive disclosure, a strategy that loads skill content in three tiers: catalog, instructions and resources. The steps below trace what enters the model's context during one conversation.

**Session start (tier 1, catalog).** The agent loads the name and description of each skill. At roughly 50-100 tokens per skill, the 20 entries come to about 1,000 to 2,000 tokens. From this point the model knows which skills are available.

**The user asks about a PDF (tier 2, instructions).** The model decides that `pdf-processing` is relevant, so the skill is activated and the full body of its `SKILL.md` file is loaded. The recommended size for that body is under 5000 tokens. The bodies of the other 19 skills stay out of context.

**The instructions mention a file (tier 3, resources).** Suppose the body refers to `scripts/extract.py`. Scripts, references and assets belong to the third tier, which is loaded only when the instructions reference those files. The model loads such files individually as it needs them, and their token cost varies.

**The total.** If no other skill comes up, the conversation has paid for 20 short catalog entries, one set of instructions and whichever resources were needed. It never paid upfront for 20 full instruction sets, so the base context stayed small while all 20 skills remained within reach.